Anthropic's cache duration measurement compared the 5-minute and 1-hour prompt cache settings on a 20-issue triage job, inserting pauses before a random share of turns. Session costs on Claude Sonnet 5, at its cache-read price of $0.20 USD per million tokens, were:

| Turns paused | 5-minute | 1-hour |
| --- | --- | --- |
| None | $0.60 | $0.70 |
| 5% | $0.69 | $0.70 |
| 10% | $0.99 | $0.71 |

The two settings tied at 5% because the pauses in that draw fell on small prefixes.